**Q: On the payroll-prep run sheet from Anthropic's Small Business plugin, where do problems like a missed clock-out show up?**

They appear inside the block of the employee they concern. The payroll-prep skill gives each person one block with regular, overtime and PTO (paid time off) lines and gross pay, and attaches flags there. It avoids collecting flags in a separate section at the bottom, because that is where they get skipped. The skill's sample block:

```
Marcus Reyes
  Regular      32.0 h @ USD 34.00      USD 1,088.00
  Overtime      0.0 h
  PTO           8.0 h               $  272.00
  Gross                             USD 1,360.00
  FLAG  Thursday 3/12 — clocked in 6:40 AM, no clock-out. Hours unknown.
        Gross above excludes that shift.
```

An owner reading the Marcus Reyes line sees the missing clock-out directly beneath his gross pay.